**Setup failed with its token: what next?**

First check whether setup runs on this Claude Enterprise MCP tunnel install, since it doesn't when you bring your own server certificate, the option that `kubectl apply` requires. If setup does run and its token is absent or was the one it failed with, an Owner or Primary Owner issues another for this tunnel. An identical failure with the fresh token goes to your Anthropic account team. The place to create it is **Setup tokens** on the tunnel's claude.ai page (for research preview tunnels, release 3.0.0 onward).